A planned rotation of signing keys does not invalidate the checkpoints an organization has stored from its Access Transparency log on Claude Platform. Older public keys remain in the published list, so their signatures can still be checked. The incoming key is listed ahead of its first signature, so a verifier can learn it in advance. The list comes from the verifier keys endpoint of the beta transparency log in the Compliance API.